**My requests run with thinking set to `"between_tools"`, and I hit the "different conversation" 400. Should I just add `"drop_block"`?**

Not here. On the Claude API, `prefix_mismatch_behavior: "drop_block"` tells the API to discard thinking blocks invalidated by an earlier change, but it needs the thinking type `"adaptive"`. With thinking off (`"disabled"` or `"between_tools"`), that switch would turn thinking on and add output tokens. Delete the invalid `thinking` and `redacted_thinking` blocks from your history by hand instead.

Manual removal is also the right route where you can't send the setting at all, and after you removed a secret, personal data, or injected text, because `"drop_block"` leaves the thinking in your stored history. All of this concerns models with preserved thinking, such as `claude-opus-5-5`.